**Q: Pasted a Claude Managed Agents vault snippet into a Java class and none of the parameter types resolve. What should the import block say?**

Vault code in the Anthropic Java SDK draws on two beta packages. `VaultCreateParams` comes from `com.anthropic.models.beta.vaults`. The credential types, meaning `CredentialCreateParams`, `CredentialUpdateParams` and the four MCP OAuth classes for create, refresh, update and refresh-update, come from `com.anthropic.models.beta.vaults.credentials`.

```java
import com.anthropic.models.beta.vaults.VaultCreateParams;
import com.anthropic.models.beta.vaults.credentials.BetaManagedAgentsMcpOAuthCreateParams;
import com.anthropic.models.beta.vaults.credentials.BetaManagedAgentsMcpOAuthRefreshParams;
import com.anthropic.models.beta.vaults.credentials.BetaManagedAgentsMcpOAuthRefreshUpdateParams;
import com.anthropic.models.beta.vaults.credentials.BetaManagedAgentsMcpOAuthUpdateParams;
import com.anthropic.models.beta.vaults.credentials.CredentialCreateParams;
import com.anthropic.models.beta.vaults.credentials.CredentialUpdateParams;
```

If the snippet also sets vault metadata or a token expiry, add `com.anthropic.core.JsonValue` for the metadata values and `java.time.OffsetDateTime` for `expiresAt`.